**Writing JSON schemas by hand for every Claude tool is tedious. Is there a shortcut?**

Yes, you can have Claude generate them. Copy your tool function, go to Claude, and ask it to write a JSON schema for tool calling. Include Anthropic's documentation on tool use as context, so that Claude can produce a properly formatted schema that follows the best practices described there. When Claude has generated the schema, copy it into your code file. A consistent variable name such as `get_current_datetime_schema` for a `get_current_datetime` function keeps things organized once you have several tools.